`ga4-data-api-report-planning` is a skill from Google Analytics Skills – Automations.app, a Claude marketplace plugin for Google Analytics 4 (GA4). It drafts read-only report requests for the Google Analytics Data API. It also validates four things: dimension/metric compatibility, aggregation, pagination and quota. The skill is used for writing API query specs and for QA (quality assurance) of responses.